**Longer outputs and reusable prompts: two Claude API betas of summer 2024**

A request to the Claude API has an input side, the prompt, and an output side, the generated tokens. In the two months after Claude Sonnet 3.5 launched, Anthropic shipped one beta for each side. The model itself appeared on June 20, 2024 across the Claude API, Amazon Bedrock, and Vertex AI, and Anthropic called it its most intelligent model yet at that time.

The output side came first. From July 15, 2024, Claude Sonnet 3.5 could generate up to 8,192 tokens for requests that carried a beta header, a request header that opts in to a feature still in beta:

```
anthropic-beta: max-tokens-3-5-sonnet-2024-07-15
```

This requirement lasted five weeks. On August 19, 2024, 8,192-token outputs on Claude Sonnet 3.5 left beta, and requests no longer needed the header.

The input side followed on August 14, 2024, when prompt caching became available as a beta feature in the Claude API. It let a developer cache a prompt and reuse it across requests. The stated gains were a latency reduction of up to 80 percent and a cost reduction of up to 90 percent. The two numbers are easy to swap: the larger one, 90 percent, belongs to cost. Prompt caching stayed in beta longer than the output extension did, becoming available without a beta header on December 17, 2024.

For five days, from August 14 until August 19, 2024, both features were in beta at once.